Several manufacturing vendors have released MCP servers with no announcement their customers would come across, according to the access-ladder reference in the Claude for Manufacturing custom-connector skill. A ready-made vendor connection is therefore easy to overlook, even though the reference ranks it as the most common good result and the best one available. Landing there has no repercussion; the one loss is anything the vendor's server leaves unexposed, which is worth stating up front. This outcome, an existing vendor-native or hosted MCP, is Tier 1 of the ladder.